**`<COMPARTMENT_UUID>` vs `<WORKSPACE_ID>` in a Claude Platform on AWS key policy: same value under two names?**

No, a workspace has two separate identifiers, and a customer-managed encryption key (CMEK) policy uses each in its own place.

The compartment ID replaces `<COMPARTMENT_UUID>` in the encryption context condition:

```json
"kms:EncryptionContext:anthropic:compartment_uuid": ["<COMPARTMENT_UUID>"]
```

The workspace ID, recognizable by its `wrkspc_` prefix, replaces `<WORKSPACE_ID>` in a full workspace ARN, the form you use when listing workspaces under `aws:SourceArn`:

```text
arn:aws:aws-external-anthropic:<REGION>:<AWS_ACCOUNT_ID>:workspace/<WORKSPACE_ID>
```

Don't paste the compartment ID into that ARN. If the final segment of your ARN doesn't start with `wrkspc_`, it holds the wrong identifier.